Two kinds of user are skipped when an app renders existing participants after joining a Zoom Video SDK for Web session mid-way: anyone whose camera is off, and the current user. A single condition in the partner-built Zoom plugin's guide filters out both before video is attached:

```javascript
if (user.bVideoOn && user.userId !== currentUserId) {
  const element = await stream.attachVideo(user.userId, VideoQuality.Video_360P);
  container.appendChild(element);
}
```

That test runs once per user in a loop, with `stream` being the media stream fetched after the join. The `currentUserId` value is read from `client.getCurrentUserInfo().userId` on the session's `VideoClient`, and the list being looped over is the result of `client.getAllUser()`.